**Q: My plan is one giant notes file in a Claude Managed Agents memory store that the agent keeps appending to. Any size limits?**

Yes, and one of them works against that plan. A memory store (beta) holds text documents called memories, and a single memory can be no larger than 100 kB, roughly 25k tokens. One ever-growing file would run into that cap. The store as a whole can contain up to 10,000 memories.

The recommended layout is many small files, each focused on one thing, in place of a handful of big ones. For example, keep formatting rules at `/formatting_standards.md` and give other topics their own paths.